**Reviewer Briefing: What to Check on a Deal Flow Digest Slide**

A deal flow digest is the single PowerPoint slide produced by the funding-digest skill in S&P Global's partner-built plugin (anthropics/financial-services repository). Anyone reviewing one can hold it against four sets of instructions that the skill gives Claude.

**Takeaways.** The slide should center on 3–5 key takeaways distilled from the most important signals. A takeaway that runs past one sentence or lacks supporting data departs from the skill's standard of "one sentence, punchy, and data-backed." Its model example is: "AI sector raised $2.4B across 8 rounds — 3x the prior week, led by a $800M mega-round from [Company] at a $12B post-money valuation."

**Trend analysis.** Claude is meant to study the data before any design work begins. The skill asks which sub-sectors have the most rounds and the most capital, whether early-stage or late-stage deals dominate, which investors are most active across the digest, how geographically concentrated the deals are, and whether pre-money valuations are compressing or expanding. A comparison of total capital deployed against a typical period is expected only if historical data is available.

**Logo origin.** No logo should come from Clearbit (`logo.clearbit.com`), which the skill rules out as deprecated and consistently failing. It also notes that Brandfetch, logo.dev and Google Favicons, all external logo CDNs, need API keys or are blocked by network restrictions.

**Logo files and appearance.** Logos belong at `/home/claude/logos/[company-name].png`, each a 128×128 PNG with a transparent background. Their height on the slide should fall between 0.35" and 0.5", because they are accents and not focal points. Styles should never be mixed randomly: where most companies have brand icons, the few fallback logos should blend in naturally.